# Worked example: a damaged CA file and the Claude Code certificate store

A developer runs Claude Code in a terminal. Her company's certificate authority (CA) certificate is installed in the operating system trust store and also sits in the file that `NODE_EXTRA_CA_CERTS` names. Her `~/.claude/settings.json`, which terminal sessions may use for `CLAUDE_CODE_CERT_STORE`, contains:

```json
{
  "env": {
    "CLAUDE_CODE_CERT_STORE": "bundled"
  }
}
```

That variable is a comma-separated list of certificate sources. With `bundled` alone, Claude Code trusts only the Mozilla CA set it ships with and leaves out the OS store.

The CA file is then damaged, and Claude Code warns: `Claude Code used only the certificates that it could read in full from the NODE_EXTRA_CA_CERTS file`. Had nothing in the file been readable, the message would be `Claude Code ignored all of the NODE_EXTRA_CA_CERTS file: it holds no certificate that Claude Code can read`. Either way, connections needing a skipped certificate can fail, and hers do.

She can repair the file by following the warning's full text, which says how. Because a skipped certificate still works when it is also in the CA certificate store, she can also bring the OS store back in:

* `bundled,system`, the default, trusts the Mozilla set and the OS store together.
* `system` trusts the OS store instead of the bundled set. On a machine whose OS store has no usable certificates at all, Claude Code would use the bundled set anyway.

She changes the value to `bundled,system` and fixes the file.